**Questions and Answers: Configuration-Controlled Hooks in Claude Code Plugins**

The answers below come from the hook-development skill in the plugin-dev plugin (anthropics/claude-plugins-official). A hook is a script that Claude Code runs when an event occurs.

*Can a setting in a file decide whether a hook does anything?*

Yes. The skill shows a script that consults a JSON configuration file:

```bash
#!/bin/bash
CONFIG_FILE="$CLAUDE_PROJECT_DIR/.claude/plugin-config.json"

if [ -f "$CONFIG_FILE" ]; then
  enabled=$(jq -r '.strictMode // false' "$CONFIG_FILE")
  if [ "$enabled" != "true" ]; then
    exit 0  # Not enabled, skip
  fi
fi

# Enabled, run hook logic
input=$(cat)
# ... hook logic ...
```

*When does this script skip its work?*

It skips when the file exists and the value read from `strictMode` is anything other than "true". The hook logic runs if the value is "true" or if the file does not exist.

*What are temporarily active hooks for?*

The skill lists feature flags for hooks, behavior specific to one project, temporary debugging, and strict validation that is enabled only when needed.

*How do users learn about the switch?*

The plugin README should document the activation mechanism, covering how to enable and disable the hook.

*What should an author do in any hook?*

The skill advises quoting bash variables, validating every input in command hooks, returning structured JSON, choosing suitable timeouts, using `${CLAUDE_PLUGIN_ROOT}` for portability, using prompt-based hooks for complex logic, and testing thoroughly.

*What should an author avoid?*

The skill warns against logging sensitive information, hardcoding paths, changing global state unpredictably, writing long-running hooks, depending on execution order, and trusting unvalidated user input.